**Claude Haiku 5.5, Sonnet 5.6, Opus 5.6, Fable 5.2: limits and base prices**

| Model | Context window | Max output | Input / output per million tokens |
| :---- | :---- | :---- | :---- |
| Claude Haiku 5.5 | 1M tokens | 128K | From $0.10 / $0.50 |
| Claude Sonnet 5.6 | 1M tokens | 128K | $2 / $10 |
| Claude Opus 5.6 | 1M tokens | 128K | $4 / $20 |
| Claude Fable 5.2 | 1M tokens | 128K | $8 / $40 |

Max output here is the synchronous Messages API limit. Haiku's "from" prices cover prompts up to 100,000 tokens.